**The `signature` of a `thinking` block under preserved thinking**

The `signature` on a `thinking` block records where that reasoning came from. On Claude models with preserved thinking (currently Claude Fable 5.1 and 5.2, Claude Mythos 5.1 and 5.2, Opus 5.5 and later, Sonnet 5.5 and later, and Claude Haiku 5.5), it records two things. One is the model that produced the block. The other is the conversation that produced it, made up of the top-level `system` prompt, the set of `tools`, and every message before the block. The Claude API compares this record with what the client sends later.